The Pricing page of Claude Platform, found at https://platform.claude.com/docs/en/about-claude/pricing, carries the full price list. Its coverage includes batch discounts, which are the reduced prices for Batch API requests, and prompt caching rates. The caching rates need a per-model lookup, since a cache read is priced differently from one Claude model to another and no single figure applies to all of them.